While debugging an agent for a ski-resort lift-status app, a backend developer prints the API response for a session and looks for the GitHub credential she sent. It is missing, and she suspects the request dropped it.

The absence is normal. In Claude Managed Agents (beta header `managed-agents-2026-04-01`), a `github_repository` resource mounts a repository into the session's sandbox, and its `authorization_token` is not echoed in API responses. The field is optional and carries the GitHub token that is used both to clone the repository and to push to it. A Python resource entry includes it like this:

```python
{
    "type": "github_repository",
    "url": "https://github.com/org/repo",
    "authorization_token": "ghp_your_github_token",
}
```

Other SDK languages spell the name differently, which is worth checking if she ports the code: Java and PHP use `authorizationToken`, while C# and Go use `AuthorizationToken`.